A furniture manufacturer's identity provider serves its login endpoints and its admin console from the same host and port. A developer wants Claude Enterprise to reach the token endpoint through the company's MCP tunnel and assumes that a route would open only that one path.

A route is broader than that. An MCP tunnel route exposes each path on its internal host and port, both to Claude and to any process that can reach the tunnel's proxy. Consider this route to the authorization server:

```yaml
routes:
  auth: https://sso.example.corp:8443
```

Every path served at `sso.example.corp` on port `8443` is exposed, including the admin console if it lives there.

For that reason, the authorization server route should point, if possible, to an address that serves only the OAuth endpoints. The developer should look for such an address before writing the route.